**My prompts are full of file paths, flags and variable names, with some Japanese mixed in. Won't Claude Code's spell checker underline half of everything?**

It's built to leave most of that unmarked. When spell checking is on, Claude Code skips text in the prompt input that looks like code:

- Commands such as `/help`
- `@` mentions, URLs, and file paths
- Flags such as `--verbose`
- Anything inside backticks
- Words containing digits, underscores, or a capital letter after the first

Your Japanese is skipped too, along with Chinese, Korean, Thai, Lao, Khmer, and Myanmar text. For an identifier that looks like an ordinary word, wrapping it in backticks keeps it out of the check.